**Q: Set previewFormat to "html" in the Agent SDK. What else makes Claude actually call AskUserQuestion?**

The preview setting controls what the options contain, while two other options push Claude to reach for the tool. The Claude Agent SDK's AskUserQuestion HTML previews demo (TypeScript, in anthropics/claude-agent-sdk-demos) passes all three to `query()`:

```ts
permissionMode: "plan",
tools: ["AskUserQuestion"],
toolConfig: { askUserQuestion: { previewFormat: "html" } }
```

`AskUserQuestion` is the tool Claude uses to put clarifying questions to the user. `permissionMode: "plan"` nudges Claude to ask before it acts, and `tools: ["AskUserQuestion"]` leaves that tool as the only one available. The `toolConfig` line is what enables the HTML previews on the options.